**Porting a service to Amazon Bedrock's `bedrock-runtime` endpoint. For the Claude features it lacks, is there a recommended substitute, or do I simply lose them?**

Two of the gaps have a stated replacement. Server-side fallback, which you request with the `fallbacks` parameter, is not supported on `bedrock-runtime`, so use the client-side fallback pattern instead. Automatic prompt caching, turned on with the top-level `cache_control` field, is also unsupported, and explicit cache breakpoints take its place.

The endpoint, which serves the `InvokeModel` and `Converse` APIs, lacks several other capabilities too. These include the Files API, Message Batches, server-side tools such as web search, and Claude Managed Agents. When you port the code, remove `fallbacks` and the top-level `cache_control` field, and switch those two paths to their substitutes.